`ThinkingConfigParamOfAdaptive` does not exist in the Anthropic Go SDK for the Claude API. Adaptive thinking, the mode where Claude chooses when and how much to reason, is configured without a helper function. Create an `anthropic.ThinkingConfigAdaptiveParam` value, write the union as a struct literal, and pass the address of the value as `OfAdaptive`:

```go
adaptive := anthropic.ThinkingConfigAdaptiveParam{Display: anthropic.ThinkingConfigAdaptiveDisplaySummarized}
params := anthropic.MessageNewParams{
    Model:     "claude-opus-5-6",
    MaxTokens: 16000,
    Thinking:  anthropic.ThinkingConfigParamUnion{OfAdaptive: &adaptive},
    Messages: []anthropic.MessageParam{
        anthropic.NewUserMessage(anthropic.NewTextBlock("How many r's in strawberry?")),
    },
}
```